**Limiting one app versus limiting the whole organization**

Two similarly worded settings restrict a Claude organization's monthly spending. To limit everything the organization uses, there is the **Monthly spend limit** under Spend limits (`https://platform.claude.com/spending/spend-limits`). To limit only what a single linked app can bill each month, there is a US dollar amount that is allowed to exceed the organization's figure. Claude's approval page calls this second amount a monthly spend limit too, which invites confusion. In Linked billing (beta), its name is the app's spend cap.